**Q: My Claude Code skill needs three separate inputs. Is the first one `$1`, like in a shell script?**

No, positions start at zero. Use `$ARGUMENTS[N]` or the shorthand `$N`, where `$ARGUMENTS[0]` or `$0` is the first argument:

```yaml
---
name: migrate-component
description: Migrate a component from one language to another
---

Migrate the $ARGUMENTS[0] component from $ARGUMENTS[1] to $ARGUMENTS[2].
Preserve all existing behavior and tests.
```

Running `/migrate-component SearchBar JavaScript TypeScript` fills `$ARGUMENTS[0]` with `SearchBar`, `$ARGUMENTS[1]` with `JavaScript` and `$ARGUMENTS[2]` with `TypeScript`. In shorthand, the same instruction reads `Migrate the $0 component from $1 to $2.` Here `$1` is the second argument, `JavaScript`.